Two developers keep arguing over whether their team's porting guidelines or their own instincts produced the better code. Their tech lead wants a fixed way to settle each disagreement and to learn something from it.

The run1-toml difference report in Anthropic's code-migration-kit-with-claude-code repository used a four-way key. It compared Translation A of toml's `encoder.py`, made from a rulebook of translation rules, with Translation B, written from scratch, and gave each difference one verdict:

- "rulebook right": A's rulebook-derived answer wins.
- "native right": B's independent answer wins.
- "both defensible".
- "both wrong".

Each difference was also tied to a rulebook section or to a gap in it. Gaps the report found were turned into numbered amendments; for example, the missing float-formatting mapping became Amendment 3.